A cloud engineer, Femi, worries that a coding session could ask the machine's metadata service for cloud credentials. He has been testing one address by hand with `curl` and suspects there are more.

His Claude Code self-hosted runners sit behind the self-hosted Agent Proxy (public beta), under an egress rule that limits what they reach. The egress check script, `egress-check.sh`, run on a throwaway runner under that rule, checks that port 80 is blocked on six cloud credential addresses:

```bash
for a in 169.254.169.254 169.254.170.2 169.254.170.23 fd00:ec2::254 fd00:ec2::23 fd20:ce::254; do
  blocked "cloud credentials at $a" "$a" 80
done
```

The script's `blocked` function attempts a TCP connection, then prints `PASS` if it is blocked and `FAIL` if it connects. The list may not cover every cloud, so Femi adds any other cloud credential address that his cloud uses.